Campfire's listing in the Claude marketplace names 12 tools for working with Campfire ERP (enterprise resource planning) data in Claude. Nine have names that begin with `get_`: `get_accounts`, `get_aging`, `get_budgets`, `get_contracts`, `get_departments`, `get_entities`, `get_tags`, `get_transactions`, and `get_vendors`. The remaining three are `balance_sheet`, `cash_flow_statement`, and `income_statement`.